`deletion_protection` is an optional Boolean on the Anthropic Terraform provider's `anthropic_beta_bedrock_memory_store` resource, and its default is `true`. While it is `true`, Terraform refuses to destroy or replace the Amazon Bedrock memory store, since either action deletes the store. Removing or replacing the store takes two steps: set the argument to `false` and apply that change first, then carry out the destroy or replacement.

```terraform
resource "anthropic_beta_bedrock_memory_store" "example_beta_bedrock_memory_store" {
  name                = "User Preferences"
  deletion_protection = false
}
```